**The four Message Batch result types**

`succeeded`, `errored`, `canceled` and `expired` are the four result types of the Claude Message Batches API. After a Message Batch has ended, each Messages request inside it has exactly one of them. A `succeeded` result marks a successful request and includes the message result. The other three types, `errored`, `canceled` and `expired`, cover requests that you are not billed for.